**Q: I've led dev teams for years. What does Delivery Hero say changes in an engineer's job once an agent like Herogen sits in the delivery pipeline?**

Rodrigue Schäfer, Delivery Hero's Vice President of Platform, said that embedding agentic technology into software delivery through Herogen, the company's autonomous delivery agent, moved the primary interface to the change request itself. In his words, this lets engineers "lead with intent rather than code," freeing them to focus on high-level innovation and complex problem-solving. He framed agentic engineering as replacing rigid programming syntax with natural language. Schäfer also stated the aim in the Claude case study on Delivery Hero: "It's about achieving quality as high as possible and going toward zero interactions with developers."